# Code review: summarizing `platform_federated_authentication` activities in Python

This function renders one activity from the Claude Compliance API feed (`GET /v1/compliance/activities`), already parsed from JSON, as an HTML row.

```python
def row(a):
    ev = a["event_data"]
    who = ev["oauth_app_id"]
    issued = a["status"]["outcome"] == "success"
    return f"<td>{who}</td><td>{issued}</td><td>{a['status']['detail']}</td>"
```

**Comment 1.** `event_data` is optional and nullable, and `oauth_app_id` is absent unless the caller was authenticating as an OAuth app. The function breaks on other attempts. Fall back to `requested_service_account_id`, the service account (`svac_...`) that the caller asked to authenticate as.

**Comment 2.** The name `issued` overstates the result. When an OAuth app made the attempt, `"success"` means only that the app authenticated, not that it received credentials. Show `outcome` as recorded.

**Comment 3.** `status.detail` explains an exchange that did not succeed, and it can repeat error text and token header values such as `kid` and `alg` verbatim. It is caller-supplied free text, so escape it.

**Comment 4.** Useful context is dropped. `federation_rule_id` (`fdrl_...`) is the federation rule that matched the request, and `issuer_id` (`fdis_...`) is the registered identity issuer. The `oidc_token` object describes the presented OIDC token through `claims`, a map of its verified claims, and `jti`, its unique identifier.

```python
from html import escape

def row(a):
    ev = a.get("event_data") or {}
    status = a.get("status") or {}
    token = ev.get("oidc_token") or {}
    cells = [
        ev.get("oauth_app_id") or ev.get("requested_service_account_id"),
        ev.get("federation_rule_id"),
        ev.get("issuer_id"),
        token.get("jti"),
        status.get("outcome"),
        status.get("detail"),
    ]
    return "".join(f"<td>{escape(c or '')}</td>" for c in cells)
```